`CMA_MAIL__PASSWORD` carries the password that a self-hosted Claude Managed Agents server uses to sign in to its SMTP server. It is set in the server's environment, not in the settings file, and it pairs with `username` in the `mail` settings. For an SMTP server that needs no sign-in, leave both out: delete `username` and set no password.